A developer who wants an agent to be able to write a program that sends out many agents in phases and merges their results turns the capability on with one value:

```json
{"type": "multiagent_20261001", "workflows": {"type": "enabled"}}
```

This object goes in the agent's `multiagent` field. Setting it enables dynamic workflows in Claude Managed Agents, which Anthropic released in beta on October 9, 2026.